A phone notification tells the user that a task has finished or is waiting for input. From there, opening the same conversation on whichever device is at hand lets them review progress, reply to questions, change direction, or collect the result, all without halting the work. A question about a dashboard asked in the Chrome side panel can continue on desktop, where the downloaded files are handled. This uninterrupted handoff between devices is part of Claude Cowork.